**Published dashboards in Claude for Manufacturing**

A published dashboard in the Claude for Manufacturing plugin is not also pasted into the conversation. Under the plugin's artifact style, the run that publishes it reports the dashboard's URL. The plugin has two live dashboards, Operations and the Quality Register, which are published to the user's own Claude artifact store and updated in place. The instruction belongs to the rule against delivering a page twice in `shared/artifact-style.md`.